Separating scaffold limitations from model limitations is a harness check for evals of Claude applications. The scaffold is what surrounds the model, including its tools, step budget, retry policy and templates. A missing tool, a tight step budget, a retry policy that gives up early or a template that drops context each looks like a capability gap from outside. Where practical, the check varies the scaffold with the model held fixed, or varies the model with the scaffold held fixed, to attribute results to the right layer.